The head of corporate development at a manufacturing company has a small team and three kinds of work piling up: slides for the board, spreadsheets projecting an acquisition's numbers, and background reading on a target and its market. He wonders whether one product covers all three.

Rogo, a finance research platform powered by Claude, claims that it does. According to its Claude Marketplace listing, Rogo generates institutional-grade decks and financial models, and it conducts company and market research. Those three outputs line up with his three piles: decks for the slides, financial models for the projections, and research for the reading on the target and its sector. "Institutional-grade" is the listing's own description of the decks and models. Rogo is available through the Claude Marketplace.